**`CRYPT_E_NO_REVOCATION_CHECK (0x80092012)`**

`CRYPT_E_NO_REVOCATION_CHECK (0x80092012)` is an error that can appear on Windows when Claude Desktop on 3P loads a git plugin marketplace, a repository with a catalog of Claude plugins. It means git couldn't check whether a certificate has been revoked. One example cause is a TLS-inspecting proxy that issued the server's certificate without a certificate revocation list (CRL) address. One fix is to have the proxy issue certificates with a CRL address that devices can reach; the other is to change git's system-level `sslBackend` and `schannelCheckRevoke` settings for that server.